# Worked Example: Fixing a Failing Test with Claude Code in Manual Mode

A developer has Claude Code set to the Manual permission mode, in which Claude asks for explicit permission before any file edit or shell command. She enters this prompt:

```
The date-formatting test is failing. Find the cause and fix it.
```

That prompt begins the agentic loop, the cycle of gathering context, taking action and verifying results.

**Gathering context.** Claude Code interacts with the model, and each reply takes one of two forms: text, or a tool call that Claude Code can execute. Here the reply is a call to a file-reading tool, so the test and the function under test are read. The prompt never said to open those files. Claude Code relies on semantic understanding to judge when a tool is needed and what to do with its output. File reading is only one capability; a web search tool is another that it could have called for a different task.

**Taking action.** Claude proposes an edit to the formatting function. Manual mode requires permission first, so the file stays unchanged until the developer approves.

**Verifying.** To learn whether the edit achieves what the prompt asked for, Claude wants to run the test. Running it is a shell command, so a second permission request appears. She approves, the test passes, and the result matches the goal of the prompt.